Spellbook is a legal AI product whose Claude-powered agents draft and review contracts inside Microsoft Word. Anthropic's customer case study on the company reports that an agreement that once took 10 hours of lawyer work now takes about one hour with those agents. Scott Stevenson, Spellbook's CEO and co-founder, called the change "a true 10x efficiency improvement."